**Q: My NVFLARE Auto-FL campaign got interrupted partway through. I believe Claude's NVIDIA FLARE plugin can still write up the results for a campaign in that state. True?**

That's correct. The NVIDIA FLARE plugin in the Claude marketplace includes a skill named `nvflare-autofl-report`, and its description says it is for "a stopped or interrupted NVFLARE Auto-FL campaign." NVFLARE is the short name for NVIDIA FLARE. The skill generates four outputs for such a campaign: a reproducible final report, a literature-outcome synthesis, a JSON summary, and a refreshed progress plot. It is listed separately from `nvflare-autofl`, the skill that handles the agent-assisted Auto-FL optimization of an existing NVFLARE job.